**Reading the result of an enrollment URL request**

After creating a Verification Portal link for a user profile on Claude Platform on AWS, code needs the link itself and its deadline. The address to pass to the end user is in `url`, and the moment it expires is in `expires_at`. A third field, `type`, never varies: its value is `"enrollment_url"`. These three fields make up the `BetaUserProfileEnrollmentURL` object returned by Create Enrollment URL in the beta User Profiles API. On the Claude API, create an action URL rather than this kind of link.